A medical writer needs a paragraph describing where a trial's side-effect reports and lab results will be entered and how typing errors get caught. The NIH/FDA Phase 2 and 3 IND/IDE protocol template in Anthropic's anthropics/healthcare repository offers customizable example text in Section 10.1.9.1. Clinical data, including adverse events (AEs), concomitant medications and expected adverse reactions data, plus clinical laboratory data, go into a 21 CFR Part 11-compliant data capture system. The writer fills in two placeholders: `<specify name of data capture system>` and `<specify Data Coordinating Center>`, the group that provides the system. According to the example, the system includes password protection and internal quality checks, such as automatic range checks, to identify data that appear inconsistent, incomplete or inaccurate. Clinical data are entered directly from the source documents.